**Q: How does the bot object in Anthropic's Streamlit support demo get at the conversation history? I only see the newest message being passed in.**

It receives the history at construction. The Python app builds the bot with `ChatBot(st.session_state)`, so the `ChatBot` class, which handles the Claude API calls, reads and appends to the same `messages` list that the interface displays. Each turn then needs only the new text, `user_msg`, which comes from `st.chat_input`:

```python
chatbot = ChatBot(st.session_state)

if user_msg := st.chat_input("Type your message here..."):
    st.chat_message("user").markdown(user_msg)

    with st.chat_message("assistant"):
        with st.spinner("Eva is thinking..."):
            response_placeholder = st.empty()
            full_response = chatbot.process_user_input(user_msg)
            response_placeholder.markdown(full_response)
```

The spinner shows while the call runs, and the finished reply is rendered in the `st.empty()` placeholder.